**Is there an exception or warning header I should catch for when Claude prompt caching fails?**

There is nothing to catch. When prompt caching on the Claude API stops hitting, requests still succeed and return normal responses. The only symptom is a higher bill, because tokens that used to be served from the cache are processed or written again.

This usually shows up as a regression rather than a bad first build. Caching works on the day it is written, someone later changes how the prompt is assembled, and from then on every request misses. Teams can run that way for months without noticing. Instead of error handling, watch the response's `usage` object, especially `cache_read_input_tokens`, which counts the tokens served from the cache on that request.